Aiko manages engineering at a small game studio and has two wishes that pull in different directions. She wants a regular look over the entire codebase by something that cannot change it, and she also wants incoming changes checked and repaired one at a time.

Claude Cookbooks has a Claude Agent SDK recipe for each wish, and its README presents them as counterparts. In "Build a Scheduled Repository Reviewer", one read-only agent reviews a whole repository on a schedule. Restricting its tools to `Read`, `Glob` and `Grep` leaves it no write tool. In "Unblocking code review with the Claude Agent SDK", a team of agents reviews each pull request and writes fixes.

For the recurring overview, Aiko opens `scheduled_repository_reviewer/scheduled_repository_reviewer.ipynb`. For per-change review with patches, she opens `pr_review_crew/pr_review_crew.ipynb`. Both paths sit under `claude_agent_sdk/`.